**Q: If I share a doc I made in Claude, does everyone get full edit rights? I want two people editing and the rest only reading or commenting.**

No, access isn't all-or-nothing. When a doc artifact (a document Claude created from your chat) is ready to share, you add teammates from your organization and choose how much access each person has. The levels range from viewing and commenting up to updating and editing the doc.

Because the choice is made per person, your setup works: give your two co-authors editing access, and give the others viewing or commenting access. Sharing options depend on your Claude plan, so check what your plan includes.